How long new hires take to become productive, how much revenue comes in per employee, and how efficient spans of control are: these three measures describe workforce productivity in Anthropic's knowledge-work-plugins repository. They are filed under the Productivity heading of the key metrics in people-report, a skill of the human-resources plugin that generates HR reports.